**Low balance, short bar**

A Claude for government billing account, the funding pool behind an organization, can lose much of its credit to expiry while little was spent, as in "$20,000.00 used (5%) · $280,000.00 expired". On the Billing page the visual indicator stays short in that case, because its length counts used credit and leaves expired credit out, while its color tracks the spend alerts. That indicator is the bar shown with "Used and expired" under the balance.